**How an unrenewable login looks to a script or Agent SDK program**

A script that runs `claude -p` (Claude Code's non-interactive mode), or a program built on the Agent SDK, gets different wording from the interactive `Login expired · Please run /login` when the saved claude.ai login can't be renewed. There the failure carries the structured error code `authentication_failed`, and its text opens with `Failed to authenticate: OAuth session expired and could not be refreshed`. The underlying cause matches the interactive case: the stored refresh token was refused by the OAuth service.